Claude Haiku 4.5 was trained on data up until July 2025. That date is its knowledge cutoff, the point at which the model's training data ends. Claude Haiku 4.5 may not be aware of events or information that occurred after July 2025, and if asked about more recent events it may not have accurate information.